**Injection and its scan pattern**

Injection is a preserved thinking edit pattern in Claude API harnesses. A reminder, status line or token count is appended to a user turn for one request only, then removed or rebuilt on the next. On models such as Claude Fable 5.2, `thinking` blocks produced after that turn were signed against the injected version. `prefix_diff.py --scan` looks for one form of the pattern, reminder tags stripped with a regex, and reports it as a lead that still needs confirming.